The Apollo.io connector for Claude enriches people, meaning that it adds contact details for a person. According to its Claude marketplace listing, it supplies work emails and, where available, phone numbers. Two conditions apply to phone numbers: they are provided only where available, and revealing them uses additional credits.